Can the real outcome still be sent? An application that uses async tools on the Claude Messages API should ask this whenever it abandons a conversation with slow work outstanding, such as at shutdown or after a user's cancellation. If the answer is no, the history would keep showing `running` as the call's latest result, and a later request could leave Claude waiting for something that will never come. Nothing in the API forces a fix. The remedy is to end the call early with a `failed` result.